While testing prompts for a customer support tool, a developer stumbles on a phrasing that gets Claude to bypass its safeguards on a subject that has nothing to do with biology. She has heard that Anthropic pays for jailbreaks and plans to send it to the bounty on HackerOne. That would be the wrong destination. Anthropic's Model Safety Bug Bounty Program is scoped only to biological jailbreaks of Anthropic's Constitutional Classifiers system. A jailbreak on any other topic belongs with Anthropic's Model Safety Disclosure Program, and so does any other model safety issue that falls outside the bounty's scope. She should submit her finding to the Model Safety Disclosure Program.